A test suite started with `pytest && coverage report` may print results for some time, yet Claude sees none of that text as it appears. The output is delivered only when the developer's application puts it in a `tool_result` block and sends the next request. This is the no-streaming limitation of the bash tool, the client tool in the Claude API through which Claude asks an application to run shell commands in a persistent session.